**Fast mode and its no-cost alternatives**

Fast mode on the Claude API (the `speed` field) shortens output-writing time for a higher price, and it is not the only lever on that time. Producing fewer output tokens, through a specified output shape or a lower effort level, adds no cost. Both changes need validation on an eval as much as fast mode does. Their gain on their own should be shown beside the fast mode result.